When a storm knocked out power across the region, a utility's outage-reporting chatbot handled far more conversations than usual. The company has a Priority Tier commitment, yet the developer sees token charges for that day.

Traffic above the committed capacity explains them. Requests beyond what an organization has committed to are served at the standard tier and priced at the standard tier. Only requests served under the commitment contribute zero token cost in the Usage and Cost Analytics API (beta). To see when the overflow happened, group hourly usage by `service_tier` in Python:

```python
import anthropic

client = anthropic.Anthropic()

rows = client.beta.organization.analytics.usage.list(
    starting_at="2026-09-18T00:00:00Z",
    ending_at="2026-09-19T00:00:00Z",
    group_by=["service_tier"],
    time_bucket_width="1h",
    order_by="time",
)

for row in rows:
    print(row.starting_at, row.group.service_tier, row.usage.total_tokens)
```

Rows marked `priority` were covered by the commitment. The same arguments sent to `cost.list` show what the standard-tier traffic cost.